# Questions about omitted arguments in the Python Agent SDK

*What does `list_sessions()` return with no arguments?*
It returns past sessions from all projects as a `list[SDKSessionInfo]`, each entry holding a session's metadata. The call is synchronous and comes back immediately. Supplying `directory` narrows the list to one project directory.

*Are results paginated by default?*
`limit`, the maximum number of sessions to return, defaults to `None`, and `offset` defaults to `0`, meaning nothing is skipped. Use the two together for paging. This call skips the first 20 sessions of the sorted results and returns at most 20 more:

```python
from claude_agent_sdk import list_sessions

second_page = list_sessions(directory="/path/to/project", limit=20, offset=20)
```

*Why do sessions from other worktrees appear?*
`include_worktrees` is `True` unless changed. When `directory` is inside a git repository, that setting brings in sessions from every worktree path.

*Which arguments does `create_sdk_mcp_server()` require?*
Only `name`, a unique identifier for the server, has no default. `version` falls back to `"1.0.0"`, and `tools`, the list of functions decorated with `@tool`, falls back to `None`. The function creates an MCP server that runs in-process in the Python application, and its `McpSdkServerConfig` return value is what `ClaudeAgentOptions.mcp_servers` takes.

*What is the default for `maxResultSizeChars` in `ToolAnnotations`, the hints passed to `tool()`?*
It is `None`. Giving it an integer of up to 500,000 sets how many characters of the tool's text result Claude Code holds inline in the conversation instead of writing the result to a file. Results with images in them are unaffected. The typed field requires Python Agent SDK 0.2.140 or later, while versions 0.1.55 through 0.2.139 take it as a keyword argument.